**Questions and answers about Anthropic Sandbox Runtime**

**Does `srt` need a container?**
No. Anthropic Sandbox Runtime, kept in the GitHub repository anthropics/sandbox-runtime, applies filesystem and network restrictions to arbitrary processes at the OS level. It is a lightweight tool built on native sandboxing primitives and proxy-based network filtering.

**What can run inside it?**
It can sandbox agents, local Model Context Protocol (MCP) servers, bash commands and arbitrary processes.

**How is it installed and run?**
The package is installed through npm and is usable as a library as well as a CLI tool. On the command line, the command to be sandboxed is passed to `srt`:

```bash
npm install -g @anthropic-ai/sandbox-runtime
srt "curl anthropic.com"
srt "cat README.md"
```

**Are child processes restricted too?**
Yes. The OS-level primitives enforce restrictions on the entire process tree.

**Which primitives does it use on macOS and Linux?**
macOS sandboxing relies on `sandbox-exec`, fed with Seatbelt profiles that are generated dynamically. Linux sandboxing relies on bubblewrap, which provides containerization with network namespace isolation.

**Why was it built, and is the interface settled?**
It was developed for Claude Code to enable safer AI agents. It is a beta research preview, made available as an early open source preview to help the wider ecosystem build more secure agentic systems. The project warns that APIs and configuration formats may evolve at this stage.